# What to send and what to omit in Claude Tag Bundle updates

The Claude Tag beta organization API has separate update endpoints for a Bundle's text, Plugins, GitHub repositories and credentials, all under `/v1/organizations/claude_tag/bundles/{bundle_id}`. This guide matches a goal to the request it needs.

**To leave something alone, omit it.** Update Bundle keeps any field that is left out. Leaving out `plugin_ids` in Update Bundle Plugins changes nothing, an omitted list in Update Bundle Repositories stays as it was, and Update Bundle Credential keeps omitted fields.

**To clear something, send null or an empty value.** Null or an empty string clears `description` and `instructions`. Null or an empty list clears the Plugin list or a repository list.

**To add a Plugin or a repository, send the full list.** Both updates replace lists. An added Plugin must be available to the organization, though one already held can always be kept. A repository entry that the list does not hold must likewise be available to the organization.

**To switch a repository between write and read-only access, send both lists.**

**Before adding `owner/*`, consider unseen access.** A repository update normally leaves untouched any access that a read does not return. Adding `owner/*` is the exception, as it removes access to a repository in that GitHub organization that Claude's GitHub App no longer reaches.

**To let a credential match new requests or to change a setting in `auth`, include the secret.** The credential keeps its identifier, and if any field is refused, no field is stored. When `read_only` is true for a credential, the change is made in claude.ai.